# Sorting Claude API traffic by endpoint for ZDR and HIPAA eligibility

A gateway log of URL paths already reveals a lot about which calls fall under zero data retention (ZDR: Legacy ZDR, or the beta EFS ZDR on `api.anthropic.com`) and HIPAA readiness.

## Paths that are ineligible for both

- `/v1/messages/batches`: batch processing requires async storage and retains data for 29 days. For some organizations, the Batch API rejects new batches under EFS ZDR or with Anthropic Human Review off.
- `/v1/files`: a file stays until someone explicitly deletes it or its configured expiration arrives.
- `/v1/skills`: Agent Skills data follows the standard retention policy.
- `/v1/tunnels`: MCP tunnels is a research preview.

## A path that is eligible for both

- `/v1/messages/count_tokens` counts tokens before you send a request.

## The path that needs a look at the body

On `/v1/messages`, the features in the request decide. Adding `skills` (Agent Skills) or `mcp_servers` (the MCP connector) invokes a feature rated "No" under both arrangements, and its data is retained according to standard policy.

These features are fully eligible for both:

- Citations
- Data residency (`inference_geo`)
- Effort (`effort`)
- Search results (`search_results` source)
- Mid-conversation system messages (`role: "system"`), which leave nothing stored server-side after the response
- Fast mode (`speed: "fast"`), since ZDR applies whatever the speed setting

PDF support is eligible for both as well, with one condition: HIPAA eligibility covers PDFs sent inline in the Messages API and excludes those delivered through the Files API.

A successful response doesn't show coverage, because the API can't be relied on to block ineligible features. Under Legacy ZDR, Covered Models (which require 30-day retention by default) count as eligible only for organizations that qualify.